`TestAccountTelemetryDestination` authorizes `POST /v1/organizations/telemetry_destinations/{id}/test` on Claude Platform on AWS. Three read actions sit beside it in the `aws-external-anthropic` IAM namespace: `ListAccountTelemetryDestinations` for `GET /v1/organizations/telemetry_destinations`, `GetAccountTelemetryDestination` for `GET /v1/organizations/telemetry_destinations/{id}`, and `ListAccountTelemetryDestinationWorkspaces` for `GET /v1/organizations/telemetry_destinations/{id}/workspaces`. All four are account-scoped. A workspace ARN has no effect on them, so the policy statement uses `Resource: "*"`.